**Annotated script: a baseline report in Python for a pass-rate eval**

One short script can answer three questions about a Claude API eval from the raw rows of its baseline run. It assumes one row per rep, a `grade` of 0 or 1, and a `case_id` field, which is this example's own name for the case identifier.

```python
import math
from collections import defaultdict
from statistics import mean

def baseline_report(rows, train_ids):
    grades = defaultdict(list)
    for row in rows:
        grades[row["case_id"]].append(row["grade"])
    per_case = {c: mean(g) for c, g in grades.items()}

    print("headline", mean(per_case.values()))
    print("noise floor ~", 1 / math.sqrt(len(rows)))  # len(rows) = n * R
    print("train", mean(v for c, v in per_case.items() if c in train_ids))
    print("test", mean(v for c, v in per_case.items() if c not in train_ids))
```

**Headline.** The number to be reported is rebuilt from the `grade` values. Any aggregate field in the results is left unread, because it isn't trustworthy until recomputed.

**Noise floor.** Strictly, this is the half-width of the paired-difference 95% confidence interval on the target metric at the current n × R (cases times reps). The script prints the rough pass-rate value `1/sqrt(n·R)`. Counting rows ties it to the rep count that the baseline really used.

**Train and test.** The two means should match within noise. If they don't, the split is re-drawn before round 1 of the hillclimb, the loop of paid tuning rounds.

The resolution check belongs at two moments: ahead of the first full pass, and once more ahead of round 1. Learning that the eval is too coarse after several paid rounds costs far more.